**Q: I've done integration work for years and care mostly about catalog and configuration data. Does the Pipe17 connector give Claude tools for that?**

A: It does. The Claude marketplace listing for the Pipe17 connector includes these tools outside of orders and shipping, grouped here by subject:

- Products: `get-product`, `get-products`, `get-product-variants`
- Inventory and locations: `get-inventory`, `get-location`
- Customers: `get-customer`, `get-customers`
- Exceptions, automations and integrations: `get-exception`, `get-automation`, `get-integration`
- Schema mappings: `get-schema-mappings`, `get-schema-mapping-context`

For integration work, note that the listing suggests asking Claude how a field maps between Pipe17, the order management system, and a connected system. It also suggests asking what inventory a SKU (stock-keeping unit) has at every location.